A floor-plan annotation tool asks the model to locate doors and windows, then draws boxes over the original scan. Its helper function converts the model's coordinates back to the scan's size with a hard-coded 1,568. After an upgrade from Claude Opus 4.6 to Claude Opus 5.6, the boxes land beside the doors.

The constant reflects older image limits. Claude Opus 4.6, 4.5 and 4.1 have limits of 1,568 pixels on the long edge and 1,568 visual tokens. Claude Opus 5.6 supports high-resolution images automatically, with limits of 2,576 pixels on the long edge and 4,784 visual tokens.

Code that rescales point or bounding-box coordinates for Claude Opus 5.6 should use the higher limits, because the lower ones can give wrong coordinates. In the helper, the developer changes the pixel limit to 2,576 and the visual token limit to 4,784.